An app running in the Simulator cannot attest itself with Apple's App Attest service, and the same holds for hardware that has no Secure Enclave. Swift developers using the beta Claude for Foundation Models package therefore authenticate to Claude with `.apiKey` for Simulator work. On a physical device they move to `.appAttest`, a mode that is also restricted by destination: it is available only if requests go to the Claude API at `api.anthropic.com`.